**How to add an unthreaded path to an agent that uses message threads**

Message threads (Messages API, beta header `message-threads-2026-08-12`) let an agent send only new messages each turn, but several features can't share a request with `thread`. An agent therefore needs a second path that sends the full conversation without `thread`.

**Step 1: route known conflicts before sending.** Each of these returns a 400 error when `thread` is present:

- the context edit `clear_tool_uses_20250919`;
- `clear_thinking_20251015` with `keep` missing or set to anything other than `"all"`;
- the `compaction` parameter, which requests compaction on demand;
- a `compaction` block carrying a `signature`, something only compaction on demand produces.

Don't route on the `compact-2026-09-04` beta header. It belongs to compaction on demand, yet sending it on a thread is permitted.

**Step 2: handle what slips through.** This Python function takes the parsed body of a `thread_unsupported_request` error and the set of features that the agent can do without.

```python
def next_step(body: dict, removable: set[str]) -> str:
    named = body["error"].get("details", {}).get("unsupported")
    if named and all(value in removable for value in named):
        return "remove_feature_and_resend"
    return "send_full_conversation_without_thread"
```

The `unsupported` list can be absent, and the API can introduce new values, so missing and unfamiliar values both fall to the unthreaded path. The value `context_management` covers the context management and compaction conflicts. A resend may fail again, because an error names one condition even when several apply.

**Step 3: account for async tools.** Threads support them only in some cases, and the failure looks different. A continue request that sends a `tool_result` block with `status: "running"`, or a later block for such a call, can return a 404 error instead of a 400.